A plugin rolled out to an organization's Claude Code users can be measured in two ways: what it costs in context, and whether it is used. Claude Code is Anthropic's command-line coding tool, and a plugin is a package that can contain skills, an MCP connector, commands and agents. This case applies to internal rollouts; usage figures for a plugin listed in Anthropic's directory are in the developer portal.